A sourcing analyst has four replies back and notices that one supplier never said how long its price holds. He wants to know where such a gap gets recorded and how the supplier is asked to fill it.

In the Claude for Manufacturing plugin's supplier-quote-request skill, the bid-comparability reference says each returned bid is read into a shared contract file, `shared/contracts/supplier-bid.md`. That contract mirrors the mandated bid structure field for field: unit prices, tooling and NRE (one-time engineering charges), tooling ownership, lead time, minimum order quantity, currency, price validity period, and exclusions or assumptions.

Any field the supplier did not supply is listed in `fields_missing`, and the restatement request, which sends the bid back to be redone in the required format, names it. Here it would name the price validity period. The reference then points to `bid-comparison.md`.